**Why a dot product can stand in for cosine similarity**

Taking the dot product of two embeddings gives the same measure as cosine similarity when both have been normalized to length 1, so the dot product is enough to score how similar they are. Embeddings from Voyage AI meet that condition. The evaluation set in the Claude Cookbook's retrieval augmented generation (RAG) guide of July 2, 2024 states this unit-length property of Voyage embeddings as the reason for the equivalence.